**I just looked at my Claude Managed Agents session and it says `idle`. Does that mean it's finished? And should I panic if I see `rescheduling`?**

No on both counts. `idle` means the agent is waiting for input, which includes user messages and tool confirmations, and it is the state sessions start in. A session that has ended shows `terminated`, whether it ended by completing or through an error.

`rescheduling` tells you a transient error occurred and the session is retrying automatically. The fourth value, `running`, means the agent is actively executing. Those four strings (`"rescheduling"`, `"running"`, `"idle"` and `"terminated"`) are the possible values of `status` on the session object in the beta Managed Agents API, as returned by Create Session (`POST /v1/sessions`).